**`cachedGet`**

`cachedGet(path, ttlMs = 60000)` is the caching example in the rate-limiting guide of the Zoom plugin in Anthropic's knowledge-work-plugins repository, which recommends caching Zoom API GET responses. Each response goes into a `Map` under its path, together with the time it was fetched. While an entry is younger than the TTL (time to live, 60 seconds by default), the function returns the stored data and makes no request.

```javascript
const cache = new Map();

async function cachedGet(path, ttlMs = 60000) {
  const cached = cache.get(path);
  if (cached && Date.now() - cached.time < ttlMs) {
    return cached.data;
  }
  const data = await zoom.request('GET', path);
  cache.set(path, { data, time: Date.now() });
  return data;
}
```